**Tying approval to open Important findings**

Once Code Review finishes on a pull request, either an Important finding remains open or none does. Claude Approvals, a public beta for Team and Enterprise plans, exposes the first outcome to rules as `fail` and the second as `pass`. The classifier that gives these answers is `claude/code_review`, which Anthropic provides with the product. A rule that should apply while the review stands as passed uses this condition in `.claude/approvals.yml`:

```yaml
if: "claude/code_review = pass"
```